A department head at a regional accounting firm missed a week of industry events and wants a recorded talk she can watch on her own schedule, one that explains Anthropic's thinking on AI in the workplace and comes from people who work there.

Anthropic offers an on-demand webinar that fits her need, titled "The Future of AI at Work: Introducing Cowork." Two speakers from Anthropic present it. Boris Cherny is Head of Claude Code at Anthropic, and Mikaela Grace works in Applied AI at Anthropic. Because the webinar is on demand, she does not have to attend at a fixed time. She can find it among the webinar resources on claude.com, at https://claude.com/resources/webinars/future-of-ai-at-work-introducing-cowork, and watch Cherny and Grace introduce Cowork.